**Q: Newcomer here, and the Claude model names blur together. Before I set up the advisor tool, what is each one meant for?**

Anthropic's compatibility list for the advisor tool (beta) gives these short descriptions:

- **Claude Fable 5.2 and Claude Mythos 5.2:** for demanding reasoning and long-horizon agentic work.
- **Claude Opus 5.6:** for long-running agentic coding and knowledge work.
- **Claude Sonnet 5.6:** the best combination of speed and intelligence.
- **Claude Haiku 5.5:** for high-volume, latency-sensitive tasks such as classification, extraction and routing.

The tool pairs an executor, which does the task, with an advisor, which offers guidance mid-generation. Pick the executor that fits your workload, then choose from the advisors it supports. Haiku 5.5 with Opus 5.6 advising is valid, while Opus 5.6 with Haiku 5.5 advising returns a `400 invalid_request_error`.